**I've got a Claude Managed Agents session where the work is graded against a rubric. How can my UI tell that grading is happening?**

Watch the three outcome evaluation events. An outcome-oriented session is one where a `user.define_outcome` event has started a rubric-graded iterate loop, and the grader reports its progress in the `span.*` namespace:

- `span.outcome_evaluation_start`
- `span.outcome_evaluation_ongoing`
- `span.outcome_evaluation_end`

A simple interface can show an "evaluating" state on the start event, keep it visible on the ongoing event, and clear it on the end event. Match the full type names, because the same namespace also holds `span.model_request_start` and `span.model_request_end`, which mark model inference and not grader progress.